**If Anthropic's own tooling holds the conversation history, am I off the hook for prefix checks?**

Mostly, with one condition. The prefix check verifies that `system`, `tools` and earlier messages are unchanged when thinking blocks go back to a model with preserved thinking, such as Claude Opus 5.6.

When Claude Code, claude.ai, or Claude Managed Agents manages your conversation history, you have nothing to change. The Claude Agent SDK is the conditional case: you're covered when the SDK manages the history and the system prompt you give it stays the same. An Agent SDK app that passes a different system prompt partway through a conversation doesn't qualify for this exemption.